**When a tool call counts as declaring no file transfers**

Two conditions make Anthropic's TypeScript upload server for Claude connectors set aside a call's file settings and use an empty object. The first is an `"io.modelcontextprotocol/protocolVersion"` earlier than `"2026-07-28"`. The second is a `revision` field in the settings for the experimental `io.modelcontextprotocol/files` extension. Either one means neither upload nor download is declared. With `@modelcontextprotocol/server` 2.4.0, the `tools/call` handler finds both the version and the client capabilities in `ctx.mcpReq.envelope`.

```ts
const envelope = (ctx.mcpReq.envelope ?? {}) as Record<string, any>;
const settings =
  envelope["io.modelcontextprotocol/clientCapabilities"]?.extensions?.["io.modelcontextprotocol/files"] ?? {};
const isNew = envelope["io.modelcontextprotocol/protocolVersion"] >= "2026-07-28";
const declared = !isNew || "revision" in settings ? {} : settings;
```